Higher charges after replacing Claude Opus 4.6 with Claude Opus 5.6 can trace back to a setting that used to leave requests at standard speed. Wherever Claude Opus 5.6 has fast mode, requests that ask for it are billed at premium prices. Claude Opus 4.6 can take the same request and run it at standard speed, which makes the setting easy to forget. Search the code for `speed: "fast"`, and delete `speed` if standard speed is what you want.